**I'm deploying a Java app that uses Claude to a server several colleagues log in to. What credential settings exist, and how should I supply one from outside the code?**

The Anthropic Java SDK has two, and neither has a default value:

- `apiKey()` accepts a Developer API key. Its system property is `anthropic.apiKey` and its environment variable is `ANTHROPIC_API_KEY`.
- `authToken()` accepts an access token, such as one that Workload Identity Federation issues. Its system property is `anthropic.authToken` and its environment variable is `ANTHROPIC_AUTH_TOKEN`.

Use the environment variable and avoid the `-D` flag, because other users of the same computer might be able to read the command line. Also remove any stale `-D` flag from your start script: a system property takes precedence over its matching environment variable.